Recurring automation, such as a review that should happen every day, does not need a person to type the prompt each time. Claude Code's scheduling options, known as scheduled tasks, repeat a prompt at a frequency that you choose. Three places can host the run: the cloud, Claude Code Desktop, or the CLI.